**Worked example: an oversize hole**

This hypothetical case follows the instructions in ncr-writeup, the skill in Anthropic's Claude for Manufacturing plugin that writes nonconformance reports (NCRs).

A quality engineer types "the inspector rejected this lot," one of the phrases the skill lists as a trigger alongside "we found bad parts" and "raise an NCR." The pasted note says only that a hole is too big.

**Capturing the finding.** Step 1 calls for structured fields: part and revision, production work order, lot, the operation where the problem was found, quantity found, the measured or observed condition, who found it, and when, with the timezone. The skill wants the condition stated as a measurement where possible, so the report should read "Hole diameter 0.512 in" and not "hole too big."

**Choosing the number.** That figure comes from the quality system's CSV or XLSX export, because the NCR quotes what the gage wrote. The consolidated workbook's normalized value is not used for it, although the work order, the lot and the parts' whereabouts still come from that dataset.

**Checking the gage.** The measurement is taken as recorded, together with its gage. If a calibration date is available, Claude is told to check it, since a characteristic measured on a gage with lapsed calibration is a finding of its own.

**Citing the requirement.** Suppose no drawing, spec, standard clause or customer PO flow-down that states the hole's requirement can be found. The skill forbids inventing one. The NCR is flagged as blocking.